**There's a card on my Claude Desktop home screen about Cowork tasks that stayed on my computer. I've got quite a few of those. Is there a way to back them all up?**

Yes. If the Claude Desktop home shows a card about these tasks, select **Export Cowork data** to keep a copy of everything. The tasks in question are earlier Cowork tasks that ran on your computer instead of in the cloud, and they stay there so you can finish them. Don't confuse this option with **Download task data**, which you select inside one task when you want to bring it into Claude Code, or with typing `/export` in a task, which saves a transcript.